Safety refusals count as failed attempts in Anthropic's output-cap benchmark, which tests per-turn token limits on internal repository tasks. Claude Opus 5.5 had two in each 16,384-token run, one in its 64,000-token run and one in its 128,000-token run. Claude Fable 5.2 had none at 16,384 or 64,000. At 128,000 it had one refusal, and a safety monitor in the evaluation environment stopped another attempt before it finished. Both were scored as failures in the 78.2% result, which would be 78.8% with the stopped attempt left out.